Permission to call `Workflow`, the custom tool that runs subtasks as parallel agents in Anthropic's orchestration mode example (Claude API, Python SDK, `claude-opus-5-6`), has two sources, both named in its description:

```python
"Opt-in: only use this tool when the user explicitly asks for a workflow, or when a "
"system message confirms that orchestration mode is on.\n\n"
```

The second source is standing: it lasts until another system message says the mode is off, and then the opt-in rule applies again. These are mid-conversation system messages, which need a model and platform that support them. Fan-out multiplies token usage.